Rules that allow no exceptions each belong in a hook, while a policy should exist as a skill before anyone enforces it. Automation comes second as well: a team starts by prompting every step manually and automates the ones that prove reliable. This ordering applies to the first real change a team runs when fixing a bottleneck in its software development lifecycle, and it comes from Anthropic's article "The path to an AI-native SDLC".